A graduate student experiments with a raw language model that has only been trained on unlabeled text. When he types a question, it does not reliably follow his instructions, and he piles on examples to coax it into acting like an assistant. What he has is a pretrained model, and the trouble is expected: such a model is not inherently good at following instructions or being helpful.

The Claude model available through the API differs on this point. As described in the evaluation output of the Claude Cookbook's retrieval augmented generation guide (July 2, 2024, the period of Claude 3 Haiku and Claude 3.5 Sonnet), it has been enhanced through fine-tuning and RLHF, both forms of additional training, to act as a helpful assistant. For instruction-following work, the student can send his requests to Claude through the API.